**Quick Start of the plugin-dev toolkit**

The Quick Start in Anthropic's plugin-dev toolkit describes creating a first Claude Code plugin in three steps, each done by asking a question. Step one is planning the structure, guided by the plugin-structure skill. Step two, if needed, is adding MCP (Model Context Protocol) integration with the mcp-integration skill, for example by asking "How do I add an MCP server for database access?" Step three, also only if needed, is implementing hooks with the hook-development skill, for example with "Create a PreToolUse hook that validates file writes".